# Worked Example: Reading the Fictional Thread INC-2032 in the On-Call Kit

Anthropic's `oncall-kit` repository on GitHub keeps a corpus of sample incident threads in the folder `test-fixtures/corpus/threads/`. One of them is `INC-2032.md`. Its heading states what kind of document it is:

```
# INC-2032 — 2026-06-29 (FICTIONAL — test fixture)
```

Nothing in the thread happened. The outage, the responder named Priya Shah and the timestamps are all made-up sample data, and the file should not be cited as a record of a real event.

Within that fiction, the thread moves through five steps:

1. **Alert.** At 22:38 on 2026-06-29, an account called alerts-bot reports that `mq-stall` is firing and points readers to #ci-alerts.
2. **Acknowledgement.** Priya Shah replies that she is on it.
3. **Investigation.** She looks at the `mq.depth` panel and searches the coordinator logs with this command:

   ```
   grep 'lease\|lock' coordinator.log
   ```

   She also consults the releases feed to see whether a deploy touched the coordinator during the window.
4. **Root cause and fix.** Her diagnosis reads "queue frozen: stale lease after coordinator deploy." The fix is recorded as "cleared lease."
5. **Resolution.** In a message marked +25m, she reports that metrics are back to baseline and resolves the incident.

The file is written in Markdown as a chat transcript, with each speaker's name in bold. It carries a 2026 Anthropic PBC copyright notice and the Apache-2.0 license identifier, the same header that appears on the repository's README.